A developer whose Zoom integration fails with a numbered OAuth error, such as 4709 or 4741, needs to know what the code means and what to try next. The Zoom plugin for Claude, which is partner-built and helps plan, build and debug Zoom integrations, keeps those answers in its oauth skill. Messages, likely causes and recommended fixes are listed code by code, with credit to Zoom's OAuth developer documentation. In the anthropics/knowledge-work-plugins repository on GitHub, the file is found at `partner-built/zoom-plugin/skills/oauth/references/oauth-errors.md`.